A configuration that costs more than one already passing the eval cannot win a cost-reduction search, whatever it scores. One measured Claude migration on a frontier-hard eval nonetheless ran its mid-tier model at high effort, paying to discover that the price exceeded the current best passing setup, the incumbent. The replayed model × effort walk skips that run on a cost projection, built from the tier's token prices and a measured token profile matched to the candidate's effort. Skipping cells this way is called pruning by incumbent cost.